**When my listener gets the budget idle event, do I need an extra call to learn what the session had spent?**

The figure arrives just before it. On the Claude Managed Agents (beta) event stream, a session that pauses at its budget (its hard spend ceiling) produces events in this order:

1. A `session.thread_status_idle` event with `stop_reason` `budget_reached` as each thread pauses.
2. A `session.usage` event with the session's cumulative usage and list cost, which is its spend at public list rates.
3. A `session.status_idle` event with `stop_reason` `budget_reached`.

The usage event always comes immediately before that session idle event. If your listener keeps the most recent `session.usage` payload, it already holds the totals when the idle event lands.